**One Claude Code rule for files scattered across a repository**

A convention sometimes applies to many paths spread around the tree, and some teams prefer all their conventions collected in one spot. For either need, Claude Code has a better fit than a `CLAUDE.md` inside each directory: an instruction file stored centrally at the repository root and matched to files by a `paths:` glob. Loading happens on demand, such as when the Read, Write, or Edit tool touches a matching file. This mechanism is called a path-scoped rule, and its folder is `.claude/rules/`.